**Questions and answers: fictional incident threads in Anthropic's On-Call Kit**

*What is the On-Call Kit?*
It is the anthropics/oncall-kit repository on GitHub, the kit behind a blog post on building a CI on-call with Claude. Its README describes a loop in which an alert fires, Claude investigates and posts a first-pass diagnosis with a link behind every claim, a human decides what to do, and Claude watches the fix land and records what was learned. The README marks it as a reference implementation that is not maintained and is not accepting contributions.

*Are the incident threads under its test fixtures real outages?*
No. The threads in `test-fixtures/corpus/threads/` are made-up incidents included as test fixtures, that is, sample data for testing. The file `INC-2018.md`, for instance, is labeled "FICTIONAL — test fixture" in its title.

*What does such a thread look like?*
`INC-2018.md` is written as a conversation in an incident channel, dated 2026-06-09. It opens with `alerts-bot` reporting that `mq-depth` is firing. A responder, Priya Shah, then investigates with the `mq.depth` panel, the coordinator logs and the releases feed. The thread goes on to state a root cause ("slow drain overnight; capacity dip"), records the fix as "noted; auto-recovered", and closes at `+12m` with metrics back to baseline.

*Where do a team's playbooks come from?*
According to the README, a team does not write them from scratch. A guided setup drafts them from the team's own incident history, reading past incidents such as alert threads. `INC-2018.md` is an invented example of that kind of thread, running from alert through investigation, root cause and fix to resolution.